**The trade-study matrix in Claude for Manufacturing**

A trade study compares candidate designs against several measures at once. The trade-study-report skill in Anthropic's Claude for Manufacturing plugin is built around a matrix with four parts:

| Part | Meaning |
|---|---|
| Criteria | What matters: cost, mass, manufacturability, lead time, stiffness, thermal performance, serviceability |
| Weights | How much each criterion matters, usually percentages summing to 100 |
| Options | The candidate designs, often the variants from the `design-space-explore` skill |
| Scores | Each option rated against each criterion |

Before any arithmetic, the skill has Claude check three things about this matrix.

The first check is the weight total, which must be 100. If it is not, Claude is to show the total, stop and ask. Silent normalization is ruled out because weights adding to 94 or 108 are either a typo or a deliberate statement that something was left out, and rescaling would pick an answer to a question nobody asked.

The second check is completeness: every option needs a score on every criterion. An empty cell counts as a gap and not as a zero. Claude reports which option and which criterion are affected and never imputes a value, since a guess placed in the table cannot be told apart from a real score and would be weighted and ranked the same way.

The third check is direction. Each criterion is either lower-is-better (mass, cost, lead time, defect rate) or higher-is-better (stiffness, first-pass yield, demonstrated margin). The skill tells Claude to state the direction explicitly for each criterion, including the obvious ones, before computing a single weighted total.